An agent definition in Managed Agents has no `thinking` field. Thinking, the reasoning Claude does before answering, is always on in this Claude Platform product, and Managed Agents sets its configuration. The developer tunes it by setting effort on the agent's model. During a session, thinking is reported through an `agent.thinking` event, which is one of the session events and has no text.